Retrieving context from a team's own documents during a support chat calls for those documents to be indexed somewhere first. In Anthropic's quickstart that place is an Amazon Bedrock knowledge base, created in whichever AWS region the developer wants, under an AWS account that has access to Bedrock. This arrangement provides Retrieval-Augmented Generation, or RAG, for the Claude Customer Support Agent in anthropics/claude-quickstarts.